To turn a remote connector's URL into the sandbox origin that Claude will accept for an MCP App, run the shell command below after setting `yourServerUrl` to your own connector URL, character for character:

```shell
node -e 'const yourServerUrl = "https://example.com/mcp"; console.log(require("crypto").createHash("sha256").update(yourServerUrl).digest("hex").slice(0,32) + ".claudemcpcontent.com")'
```

It prints 32 hexadecimal characters followed by `.claudemcpcontent.com`. That printed string goes into `_meta.ui.domain` on the app's resource, where Claude validates it against the connector URL.